**Beginner here, writing my own tool loop for the Claude Messages API. If Claude calls something, how does it know which answer belongs to which call?**

Through the call's `id`. Every `tool_use` block in `response.content` gives you three things: `name` (which tool to run), `input` (its arguments) and `id`.

```json
{
  "type": "tool_use",
  "id": "toolu_123",
  "name": "calculator",
  "input": {"operation": "add", "a": 1234, "b": 5678}
}
```

Run the tool, then repeat that `id` as `tool_use_id` in the `tool_result` block of your next user message:

```json
{"type": "tool_result", "tool_use_id": "toolu_123", "content": "6912"}
```

A turn can span several requests when Resumable Messages (beta) are enabled, and then the tool calls can sit in earlier responses of the turn. For most projects, the tool runner handles this bookkeeping automatically.